**Q: We deleted one of our identity providers in Claude and now a whole domain can't log in. Shouldn't the SSO requirement have cleared itself?**

Deletion doesn't clear it in most cases. When you delete an identity provider from a Claude parent organization, its domains keep their Require SSO settings unless it was the last identity provider with SSO connected. Users on a domain that requires SSO and has no other identity provider with SSO set up can't sign in until the domain is routed to another one. A parent owner or admin does that on the **Domains** page, using the pencil icon in the **SSO sign-in at** column. Multiple identity providers are in beta for parent organizations enrolled in centralized management, on Enterprise plans and Claude Platform.